**I'm new to CSS and keep seeing class names like `col-md-6` and `lg:flex-row` in HTML. What do they do?**

They are responsive utility classes from CSS frameworks. As Anthropic's article "Build responsive web layouts" explains, frameworks such as Bootstrap and Tailwind provide responsive class systems that abstract away media query logic. A developer adds a class like `col-md-6` or `lg:flex-row` to an element, and its styles apply automatically at a predefined breakpoint, meaning a viewport width that the framework has already set. The article illustrates the approach with a grid of three cards:

```html
<div class="grid grid-cols-1 lg:grid-cols-3 gap-4">
  <div class="card">...</div>
  <div class="card">...</div>
  <div class="card">...</div>
</div>
```

The responsive behavior is declared in the `class` attribute instead of in a hand-written media query.